**Q: I heard MCP is getting rid of roots, sampling and logging. What does the proposal actually change?**

Very little changes at first. SEP-2577, "Deprecate Roots, Sampling, and Logging", is a Model Context Protocol (MCP) proposal created on 2026-04-14 with the status Final. Its overview lists three changes:

1. The deprecated features are marked with `@deprecated` annotations in the schema.
2. Deprecation notices are added to the documentation pages for those features.
3. No wire-level protocol changes are made during the deprecation period.

The third point means that messages between clients and servers look the same as before. The deprecation signals that you should stop building on these features and plan for their eventual removal. SEP-2577 is a historical record of the accepted design, so the current MCP specification and its changelog hold the authoritative requirements.